**When sales forwards a new prospect's NDA**

Direct approval for GREEN agreements and follow-up on flagged issues for YELLOW and RED ones is how counsel finishes handling a prospect's non-disclosure agreement (NDA) in an example from Anthropic's Legal Productivity Plugin. In that example, the NDA comes from a new prospect and reaches legal through the sales team. The color rating that decides between the two paths comes from running `/triage-nda` on the document. The plugin's README presents this sequence as its NDA Triage example workflow.